# Questions about fetching a claude.ai export for Claude Desktop on 3P

*What happens when I click **Sign in to claude.ai…** in the import wizard?*
Claude Desktop on third-party (3P) opens claude.ai in your browser. You sign in if asked and then click **Authorize**.

*Why did a colleague see an organization selector when I didn't?*
The selector appears only for accounts that belong to more than one organization. If your administrator listed permitted organizations with `allowedOrganizationUuids` under `claudeAiImport`, a sign-in to any other organization or to a personal account is refused.

*How much access does **Authorize** give?*
The prompt comes from Claude Desktop Import, and the single permission it receives is a one-time export of your own data.

*I authorized, and the wizard shows no chats yet. What remains?*
Switch back to Claude Desktop and click **Fetch export**. That click makes the wizard request the export from claude.ai, download it, and show what it contains.

*Where does the emailed link come in?*
It belongs to the other route, where you export from claude.ai yourself and then choose the downloaded file in the wizard. claude.ai emails a download link when that export is ready.

*How long is the emailed link valid?*
It expires after 24 hours.

*Can every account use the sign-in route?*
No. Team and Enterprise members need a workspace owner to enable member data export, which isn't possible in a HIPAA-ready organization. Members of organizations that use customer-managed encryption keys can't import with **Sign in to claude.ai**. Personal accounts can always export.